# Questions a Law Firm Associate Might Ask About `ip-legal`

**What does the plugin contain?**
The IP Counsel Plugin, found in Anthropic's claude-for-legal repository on GitHub, has eleven skills. In alphabetical order they are cease-desist, clearance, cold-start-interview, fto-triage, infringement-triage, invention-intake, ip-clause-review, matter-workspace, oss-review, portfolio and takedown.

**Can one client's information bleed into another's matter?**
The matter-workspace skill is built for multi-client practices. It isolates every client or matter so that context does not leak across them, and it can create, list, switch and close workspaces.

**Will it send a cease-and-desist letter on its own?**
No. The cease-desist skill drafts a letter, or triages one, and routes it through the approval matrix that the practice has defined before sending. It waits for the approver.

**What about DMCA takedowns?**
The takedown skill works on either side of such a copyright dispute, preparing a DMCA notice, a response to a received takedown, or a counter-notice.

**Does anything run without being asked?**
Commands run only when invoked, whereas agents run on a schedule. The scheduled agent, ip-renewal-watcher, defaults to a weekly cadence. It watches the portfolio register, works out which renewals, affidavits and maintenance fall due in the next 90 days, and posts a ranked deadline report.

**Where do my settings live, and will an upgrade erase them?**
The command `/ip-legal:cold-start-interview` writes them to `~/.claude/plugins/config/claude-for-legal/ip-legal/CLAUDE.md`, a path that survives plugin updates. Later changes are made by editing that file directly. The plugin's bundled `CLAUDE.md` is only a template, and each upgrade replaces it.